Request-code review is the estimating side of a Claude API cost profile, and it has two jobs. Where Usage and Cost Analytics API reports are out of reach, because nobody holds a credential for them or the traffic runs on a cloud platform they do not cover, it stands in for them. Where the reports are available, it adds structural facts that no usage report can show, such as what is placed in each request. The review matters because the way requests are built decides which cost levers pay off.